**The tool call test for a Claude Enterprise MCP tunnel**

The tool call test is the last step in applying a change to a Claude Enterprise MCP tunnel. It follows the rollout checks, which are pod status on Kubernetes (Helm, Argo CD or `kubectl apply`) and the proxy and tunnel client logs on Docker Compose. One exception exists: this closing step doesn't apply when the steps of another procedure sent you to apply the change.